**The three arms of the Claude Cookbook latency recipe**

"Multi-agent teams under latency pressure and budgets", a Python recipe in the Claude Cookbook, yields three arms, or configurations, to compare for a team made of a lead agent and helpers. The first has no clock at all. The second shows the shared elapsed-time clock, such as `[elapsed 252s]`, together with latency pressure, one added sentence saying that time matters. The third shows the clock with a latency budget, a second number on the line as in `[elapsed 252s / 600s]`, with no accompanying prompt text.